The catalog team at a public library wraps its deploy script in a shell job that posts "finished normally" whenever the script exits. One morning the post appeared, yet the log's closing line was not the usual `Session idle: end_turn`.

Their script follows the Python tutorial client for async tools in Claude Managed Agents (beta, header `managed-agents-2026-04-01`), which runs a custom `deploy` tool in the background. It leaves the event loop on more than one stop reason, the value that says why the session went idle:

```python
case "session.status_idle":
    if event.stop_reason.type != "requires_action":
        print(f"Session idle: {event.stop_reason.type}")
        break
```

Only `requires_action`, where a call waits on the client, keeps the loop going. Every other stop reason type is printed and ends the program. The job should therefore read the printed reason, or compare `event.stop_reason.type` with `end_turn`, before it reports a normal finish.